`ccr_agent_proxy_rule_created` marks the addition of a Claude Tag domain entry in the Activity Feed, and `ccr_agent_proxy_rule_updated` marks a later change to it. In these names, a proxy rule is a domain entry or the hosts and paths that get a Bundle credential. Each event describes the entry as it is after the change. The feed records them whether the change came from claude.ai or from the Claude Tag API (beta, Claude Enterprise organizations only), and only while the Compliance API is on for the organization.